For the frontend of the sample project management app in Anthropic's archived re:Invent 2025 coding agent demo to reach its backend, CORS (cross-origin resource sharing) permits the CloudFront domain as origin. Responses from every endpoint are JSON, and failures are signaled with standard HTTP status codes. The base URL is provided when the frontend is built, through an environment variable that the API contract in Canopy's `prompts/canopy/BUILD_PLAN.md` names `VITE_API_URL`.